Amazon Bedrock, listed separately from Amazon Bedrock (bedrock-runtime), supports turning off thinking through the Messages API on seven Claude models: Opus 5, Opus 4.8, Opus 4.7, Sonnet 5.5, Sonnet 5, Haiku 5.5 and Haiku 4.5. Turning off thinking means Claude answers with no reasoning first. Claude Opus 5 and Claude Haiku 5.5 use `thinking.type` `disabled`, while Claude Sonnet 5.5 uses `between_tools`, and all three require `high` effort or lower.